Customer service is called a natural starting point for AI agents in Anthropic's October 30, 2025 article "Building AI agents for financial services", on the grounds that the area had already proven successful. The article noted that multilingual virtual assistants handled hundreds of millions of interactions annually. It added that customer service agents automate routine tasks such as balance inquiries and card replacements while delivering 24/7 responses.